**Questions and answers about working with Monk data through an AI assistant**

*What does the Monk MCP server do?*
Its Claude marketplace listing says that it enables AI assistants to connect directly to your instance of Monk, the finance platform. You then use natural language to get work done, with checking balances and verifying collections offered as examples.

*Which tools concern customers?*
Five tool names refer to customers: `get_customer`, `list_customers`, `list_customer_balances`, `get_customer_activity` and `get_customer_by_stripe_id`. Among them, `list_customer_balances` is the one whose name mentions balances.

*Which tools concern invoices and conversations?*
There are four. Invoices are the subject of `get_invoice` and `list_invoices`, and conversations are the subject of `get_invoice_conversation` and `list_ar_conversations`.

*Are permissions applied when an assistant works with the data?*
According to the listing, they are. The server's tools are for querying and interacting with your data, and both configurability and permissions are enforced by security roles.

*What other controls does Monk describe?*
Authentication, authorization and risk mitigation features are the means by which the server maintains control, as the marketplace description puts it. These are named alongside the security roles that enforce permissions.